**Choosing a Manufact Tool for a Question About Servers or Organizations**

The Manufact plugin for Claude works with MCP servers and MCP Apps in Manufact, which its Claude marketplace listing describes as "the cloud built for MCP". The listing says the plugin is for deploying, monitoring and managing them. This guide matches common questions to the plugin's server and organization tools, going by each tool's name.

**When the question is about a server**

| Question | Manufact tool |
|---|---|
| Which servers are there? | `list_servers` |
| What are the details of one server? | `get_server` |
| What is the server's domain? | `get_server_domain` |
| What events has the server had? | `list_server_events` |
| How does the server break down by client? | `get_server_client_breakdown` |
| How does the server break down by tool? | `get_server_tool_breakdown` |

For an overview rather than one of these specific views, the plugin also has `get_observability_overview`.

**When the question is about an organization**

| Question or task | Manufact tool |
|---|---|
| Which organizations are there? | `list_organizations` |
| What are the organization's statistics? | `get_organization_stats` |
| Invite someone as a member | `invite_org_member` |
| Which invitations exist? | `list_org_invitations` |
| Withdraw an invitation | `cancel_org_invitation` |

The five organization tools use two spellings. Two of them write the word out, in `list_organizations` and `get_organization_stats`. The three that deal with invitations shorten it to `org`: `invite_org_member`, `list_org_invitations` and `cancel_org_invitation`. Among the server tools, all six names contain `server` or `servers`, and `get_observability_overview` contains neither.